The Tunnels API, a research preview in the Claude API with paths under `/v1/tunnels`, supersedes the Admin API endpoints at `/v1/organizations/tunnels`. Those older endpoints have not been removed: they stay available during a migration window. The replacement requires the `anthropic-beta: mcp-tunnels-2026-06-22` header and may itself change without a deprecation period.